Another model launch, another chart of impressive scores, and cancer biologist Elena still can't say whether the new release will handle her literature summaries any better. Her usual test is to try a random question and go by feel.

AI Fluency for Scientists (beta), on Claude Academy, recommends building a personal benchmark, a repeatable way to measure whether AI is improving at the tasks you care about. The reasoning is that new models come out often and their public scores say little about your own work.

The course's final section, "Set benchmarks for the progress that matters to you", leaves learners with their own benchmark of five tasks. With it, Elena can tell in minutes whether a new model is better at her work. The section also has her decide in advance what she will do when it is.